**Putting Alice's Slack token into her vault**

An application has a vault for Alice and an OAuth token for Slack's MCP server. In Claude Managed Agents, a vault is where such MCP credentials are kept. To save the token with the Anthropic Java SDK, the code passes the vault's ID first, then a params object with a display name and the auth details (`slackAuth`, built from `BetaManagedAgentsMcpOAuthCreateParams`). The beta method that takes these two arguments is `client.beta().vaults().credentials().create`.

```java
var params = CredentialCreateParams.builder()
    .displayName("Alice's Slack")
    .auth(slackAuth)
    .build();
client.beta().vaults().credentials().create(vault.id(), params);
```